**Q: How do I make a new RBAC group in Python, then see all the groups we have?**

Use two beta methods of the Anthropic Python SDK on `client.beta.organization.rbac_groups`, the resource for an organization's RBAC (role-based access control) groups. The `create(**params)` method sends POST /v1/organizations/rbac_groups and gives back the group as a `BetaRBACGroup`. The `list(**params)` method sends GET to the same path and returns `SyncPageCursor[BetaRBACGroup]`. Neither one takes a group ID as a positional argument, because both work on the collection path.

```python
# create_params and list_params hold each request's parameters
group = client.beta.organization.rbac_groups.create(**create_params)  # BetaRBACGroup
groups = client.beta.organization.rbac_groups.list(**list_params)     # SyncPageCursor[BetaRBACGroup]
```